**I always pull a new task's description from the tool call input, because the `TaskCreate` result only has the ID and subject. Is that still the way to do it?**

Treat that as the fallback. In the TypeScript Agent SDK, `TaskCreate` returns a `task` object with the assigned `id` and the `subject`. On Claude Code v2.1.317 or later it also returns `description`, the text that Claude Code saved. For display, read `task.description` first, and use the streamed `tool_use` input only when the field is absent.

```typescript
type TaskCreateOutput = {
  task: { id: string; subject: string; description?: string };
};
```

From Claude Code v2.1.268 (SDK v0.3.268), `TaskCreate` is available by default only on Claude Opus 4.7, Claude Sonnet 4.6, Claude Haiku 4.5 and earlier models, and others require opting in.